In canva-creator, a skill from Anthropic's small-business plugin, the inventory of available assets draws on several places. Text comes from the approved content brief: product names, offer copy, taglines and pricing. Product image URLs come from the connected storefront, read during the pre-flight checks before the campaign starts. Photos may already be uploaded to Canva or sit on the owner's disk, and brand kit colors and fonts count on Canva Enterprise. Existing Canva uploads are listed with:

```
GET /v1/assets
```

Any price in a caption must come from the storefront's returned value or from the brief, never from memory.